**A Claude Code mod's pane or band is empty**

An empty pane or band, or one displaying Claude Code's usual content, means the tree returned by the mod's hook failed validation. A `Box` in a pane whose `flexDirection` is not `row`, `column`, `row-reverse` or `column-reverse` is one example. The mod and the reason appear in a `hook skipped` line in the transcript or debug log. When that reason is truncated, the rest is in the debug log under `a hook returned a tree that does not validate`. A line with `refused:` right after the site's name, as in `ui.render (Pane) refused:`, points to a size limit instead (v2.1.307 and later).